**Where does an "assistant turn" end in a tool loop?**

*A colleague and I are arguing about vocabulary. She says that each `client.messages.create` call is its own turn. I suspect that it's bigger than that. Who's right?*

You are. In a Claude API tool loop, the assistant turn runs from the user's question to Claude's final answer, however many API calls happen in between. Take Anthropic's Python inventory agent on `claude-opus-5-6`. The question "Will product MUG-7 sell out before a reorder lands?" needs three requests: the first ends in a lookup of MUG-7, the second in a lookup of supplier SUP-2, and the third in the answer. Those three requests together form a single assistant turn, with thinking after each tool result.